A limited number of days, up to 28, is what encrypted prompts, responses, and model reasoning spend in a customer's own bucket once the request has been sent. That holds on both Claude Platform and Claude Models on Google Cloud (Anthropic managed). The encrypted content is Sealed Safety Data, a category of Enterprise Frontier Safeguards (EFS), which is in beta. The name for this stretch of time in the bucket is the retention period.